A dedicated `cwd` directory in `ClaudeAgentOptions` isolates Claude Agent SDK demo runs from a user's real Claude Code sessions. The SDK files transcripts by project directory, so a directory used only for the demo gets its own bucket under `~/.claude/projects/`. In Python:

```python
import os
from pathlib import Path
from claude_agent_sdk import ClaudeAgentOptions

DEMO_DIR = str(Path("session_browser_demo").resolve())
os.makedirs(DEMO_DIR, exist_ok=True)
opts = ClaudeAgentOptions(cwd=DEMO_DIR)
```

The relative path resolves against the working directory of the running process or notebook kernel.